Your conversation with Claude can carry on after a request to summarize it returns nothing. No matter why the summarization call stopped, leaving the messages as they are and trying again on a later turn is allowed under on-demand compaction, the Claude API beta that uses the `compact-2026-09-04` header. Cost tracking should include the unsuccessful try, because it is billed. Zero usage appears only if no call could be made. Both cases are recorded in the response's `usage.iterations`.